**Triggered by an event or by a request**

If something in Claude Code should happen because a file was saved or a tool is being called, the trigger is an event, and the event-driven feature is a hook. If instructions should come into play because of what the user asked for, the trigger is the request itself, and the request-driven feature is a skill.